**We already run employee training through an LMS. Can that play any part in our Claude Enterprise rollout, or should Claude training stay separate?**

It can play a real part. If your organization uses an LMS (learning management system), package your Claude training into trackable courses there. Doing so gives you two things. You can monitor enablement coverage, meaning how much of your workforce has actually completed the training. You can also tie course completion to access or to feature rollout milestones, for example by making a course a step before a team receives a newly introduced feature.

LMS integration is one piece of a structured Claude Enterprise training program, next to all-staff 101 workshops, department-level sessions and office hours. It applies only if you already have an LMS.